**`GIT_SSL_CAINFO` and `GIT_SSL_NO_VERIFY`: when the runner handles them specially**

`GIT_SSL_CAINFO` and `GIT_SSL_NO_VERIFY` are git environment variables that control certificate checks. A Claude Code self-hosted runner gives them special handling when either one is set in its environment and its sessions use Anthropic-managed git, where the runner's clone and the session's fetches and pushes go through Anthropic. This handling requires the runner to run Claude Code v2.1.283 or later. Self-hosted environments are in public beta on Team and Enterprise plans.